**Trigger phrases for contact-actions**

The contact-actions skill of the Common Room plugin (anthropics/knowledge-work-plugins) lists the requests that set it off. Five of them start an action: "put everyone who [signal] into [sequence]", "enroll [contacts] in [sequence]", "push [segment] to the call list", "run a call blitz on [signal]" and "export [contacts] to Salesforce". Two more ask about a run that already happened: "did that go through" and "why did [contact] fail". The bracketed words are placeholders for the seller's own signal, sequence, segment or contacts.